**Q: How do I hook Claude up to FactSet or MSCI for my team?**

Go to the connector directory in Claude's settings. Anthropic's "Cowork and plugins for finance" announcement names it as the place to connect Claude to FactSet, MSCI or other enterprise data sources. From the connector directory, admins can do two things: authorize connections, and bundle those connections into plugins for their teams. FactSet and MSCI are offered as MCP connectors, which give Claude direct access to institutional data platforms. The FactSet connector covers market data, estimates and research, while the MSCI connector covers MSCI's proprietary index data.